Five topics recur for every tool that Anthropic executes on a developer's behalf through the Claude API: domain filtering, Zero Data Retention (ZDR) eligibility, turns that combine these tools with ones the application runs itself, continuing after a `pause_turn` stop reason, and the `server_tool_use` response block. A developer who learns them while adding web fetch meets the same mechanics when adding web search. The category that shares them is called server tools.